The head of sales at a software company is asked what her team can provide for the document going to potential acquirers. No buyer has signed a letter of intent yet, and she wants to know what will be said about the company's biggest accounts.

The cim-builder skill, from the Investment Banking plugin in Anthropic's anthropics/financial-services repository, gives a Confidential Information Memorandum (CIM) a Customers & Sales section of 3-5 pages. It holds a customer overview by number, segments and geography. It also holds top customer analysis, customer concentration and retention metrics, the sales process and go-to-market strategy, and pipeline and backlog.

The top customer analysis carries a condition: it is "anonymized if pre-LOI", where LOI means letter of intent. Her company's process is still at that stage, so under the skill's structure the largest accounts appear in anonymized form.